**Q: Does Claude Code call my header script on every request? My tokens expire fast.**

No. Claude Code (v2.1.341 or later) caches the headers that your `customHeadersHelper` command prints, and reruns the command for a request in three situations:

- The cached headers are older than five minutes. Change that interval with the `CLAUDE_CODE_CUSTOM_HEADERS_HELPER_TTL_MS` environment variable.
- A JSON Web Token (JWT) in the headers expires within 30 seconds, provided it had more than 30 seconds left when your command printed it.
- The request fails with `401` or `403`.

After a `401` or `403`, Claude Code resends the request once, and only if the new headers differ from the old ones.